No explanation accompanies the `401` `Authentication failed` response that an Azure workload receives when its Microsoft Entra token exchange with the Claude API is denied. Decoding the Entra-issued token will reveal its claims, but that is the second step in diagnosing a Workload Identity Federation failure. Begin by looking up the deny reason in the Claude Console, at `platform.claude.com/keys/workload-identity?tab=history`, which is the authentication history page.